A bookkeeper at a small firm has a client whose books now include on-chain transactions. She already works in Claude Code and wants tooling there that understands blockchain accounting. The TRES Finance plugin fits this need. Its README describes it as the official TRES Finance (tres.finance) plugin for Claude Code, covering blockchain accounting workflows, ledger management and transaction analysis.

The plugin's files are in the GitHub repository anthropics/claude-plugins-community, in the folder `tres-finance-plugin`. Inside it, `.claude-plugin/` holds `plugin.json` (plugin metadata and userConfig) and `marketplace.json` (the marketplace listing). A `skills/` folder holds the individual skills, each a set of instructions for one job, such as `tres-recon-gaps` for reconciliation gap resolution or `tres-tx-story` for a transaction flow diagram and explanation.